Deploying and governing custom agents across the whole software development lifecycle, from the first code written through agentic code review, is the purpose of Qodo's unified platform. Embedding context-aware AI into the same lifecycle, with control, security and governance for the organization, is the focus of the AI infrastructure from Tabnine. The IDEs IntelliJ IDEA and PyCharm come from JetBrains. Anthropic's "Powered by Claude" directory, which lists businesses that use Claude, groups these three companies in its Coding tools category.